**Alerting on sandboxes that reject their own network**

*I'm writing log alerts for self-hosted Claude Managed Agents on Kubernetes. Is there a fixed string for when a sandbox won't launch because its network is too open?*

Match on `refusing to start: this pod can still reach`. The sandbox pod's `worker` container logs it when a startup check fails, that is, when the pod connects to an address that should be blocked. That address follows the message.

For the runbook, three causes are common:

- The network plugin isn't enforcing network policies for that address's IP version, IPv6 included.
- One of your own network policies or host firewall rules opens the address. Exclude sandboxes from it.
- The address belongs to a node's DNS server, such as NodeLocal DNSCache or LocalDNS on AKS, which you turn off.